A sales analytics tool has Claude run calculations over uploaded spreadsheets. One afternoon a request misses the prompt cache, and the developer writes logic that treats every miss as proof that the working environment was wiped too.

That logic ties together two separate things. The Claude API's code execution tool, a server tool, has a container, and the container's state is independent of the prompt cache. The prompt cache holds a processed request prefix made of `tools`, `system` and `messages`. A hit or a miss there says nothing about the container, so the developer should track each separately.

Code execution results in the conversation do get cached. When the request already has at least one `cache_control` marker, the API automatically places a breakpoint on the server tool result before the next loop iteration, always with the default 5-minute TTL.